A construction firm's intranet has a page telling employees which connectors are off the table for requests in Claude. Someone updates it by hand, and it has drifted from what administrators actually set.

In Claude Enterprise, a connector request block marks a connector that the organization has blocked from requests. The Admin API's Connectors API exposes these blocks:

```text
GET /v1/organizations/connector_request_blocks
GET /v1/organizations/connector_request_blocks/{directory_connector_id}
```

The first path supplies the blocked connectors for the intranet page. The second takes the `directory_connector.id` of a request or block and addresses that connector alone.

While the Compliance API is on, the developer can call both with a Compliance Access Key carrying `read:compliance_org_data`. The Connectors API is in beta, so each request needs `anthropic-beta: ce-connectors-2026-09-16`, or it returns 404 Not Found. Organizations with HIPAA readiness enabled don't have access to the API.